**Q: We have years of team chat and we're bringing in AI agents. What should we change so they can actually use that history?**

Anthropic's article on how Slack builds human-agent teams gives three practices for treating conversation history as a knowledge base. First, default to public channels. Agents can only learn from what they can see, so decisions made in direct messages (DMs) or private threads are invisible to them and stay lost to the organization. Second, ask for reasoning as well as the record: have an agent reconstruct why something was decided and how the context has shifted since, not just what was decided. Third, connect more context, such as meetings, emails, calendars and document repositories. The more of it you connect, the less your team repeats itself.